Marco's warehouse support agent on the Claude API carries a handbook, dozens of tool descriptions and a long history in every request. He wants it to start answering sooner, but he cannot simply delete everything.

There are three approaches to sending fewer input tokens. The first is to trim the prompt, removing the parts that the task doesn't use. The second is to defer context, keeping it out of the prompt until the model needs it, as tool search does for tools and Skills do for instructions. The third is to make access efficient, for example with a tool that returns only the handbook pages a task needs.

None of them is a guaranteed win, because each can add an extra call or more tokens downstream. Marco should run an eval that measures accuracy and latency, and let its results decide the shape of his input.